**Q: Am I right that processed data and calculated data are separate branches in the Allotrope Simple Model layout used by Anthropic's instrument-data-to-allotrope skill, and that only the processed side shows a document for processing details?**

Yes, that matches the hierarchy in the skill's Field Classification Guide, a reference file in the bio-research plugin. Both branches hang off a `<technique>-document` in the Allotrope Simple Model (ASM).

The `processed-data-aggregate-document` contains `processed-data-document[]` entries, and each entry holds a `data-processing-document` together with the processed results. The `calculated-data-aggregate-document` contains `calculated-data-document[]` entries, and the hierarchy shows no `data-processing-document` under them.

The guide's rules tell the two apart: results of an algorithm or processing method applied to raw data, such as a peak list, are processed data, while values computed from other measurements in the analysis, such as viability %, are calculated data.